**I signed in with `ant auth login`, but the `ant` CLI doesn't show resources from my other Claude Console workspace. I thought a login covered my whole account?**

A usual sign-in covers one workspace. The CLI saves each sign-in under a profile, and the first time you sign in under a profile, the browser asks you to select a workspace. If you belong to several Claude Console organizations, it asks for the organization before that. The token you receive is scoped to the chosen workspace, so resources belonging to other workspaces aren't visible to the CLI.

To name the workspace on the command line and bypass the workspace picker, pass its ID:

```bash
ant auth login --workspace-id wrkspc_01...
```